A backend engineer at a travel booking firm has been building HTTP requests by hand to register a new itinerary assistant, and she decodes each JSON reply into a struct that she maintains herself. She would like a typed Go call in place of that code.

The Anthropic Go SDK (anthropic-sdk-go) has one in its beta `client.Beta.Bedrock` namespace. `client.Beta.Bedrock.Agents.New` creates an agent by calling POST /v1/agents. It takes a `context.Context` and an `anthropic.BetaBedrockAgentNewParams` value, with no ID argument, and returns a pointer to the agent together with an error.

```go
// params is an anthropic.BetaBedrockAgentNewParams
agent, err := client.Beta.Bedrock.Agents.New(ctx, params)
if err != nil {
	return err
}
// agent is a *anthropic.BetaManagedAgentsBedrockAgent
```

Her hand-written struct gives way to `anthropic.BetaManagedAgentsBedrockAgent`, the type that the SDK returns from this call.